An eval cycle, in Claude API cost optimization, is the round of test runs that checks one change against a quality eval, and it has to be earned. A lever does not qualify if its savings ceiling (the most it could save) is a small fraction of the bill. It also fails to qualify if the savings would not repay the approved runs and the effort needed to validate it. On any given workload, most levers will not make the list.